**Q: How does Anthropic learn that I've confirmed a customer is eligible for EFS on Bedrock? Is there a form somewhere?**

You attest in the API call that creates the end customer's user profile, the record that identifies them to Anthropic for Enterprise Frontier Safeguards (EFS) on Amazon Bedrock. In the Python SDK, pass `name`, `policy_attestations` with the `elst_` ID of the eligibility list you checked, and the beta value:

```python
import anthropic

client = anthropic.Anthropic()

profile = client.beta.user_profiles.create(
    name="Example Co",
    policy_attestations={
        "efs_edc_20261119": {
            "type": "list",
            "eligibility_list_id": "elst_011CZkZEw1jJdr7oATSiWoB2",
        },
    },
    betas=["platform-efs-attestation-2026-11-05"],
)

print(profile.id)
```

Store the returned `uprof_` ID, then pause. A platform must not go on with onboarding until Anthropic has approved the new profile.